Forcing a specific computer or browser member through a `tool_choice` of type `tool` fails in the Claude Messages API, as does naming the toolset itself; `auto`, `any` or `none` work instead. Programmatic tool calling is also ruled out, because a code execution caller can't be listed in `allowed_callers`. Adding `input_examples` or `strict: true` is refused as well. On `computer_toolset_20260801` and `browser_toolset_20260801`, all of these cases return `invalid_request_error`.